**Trying a plugin you are still editing in Claude Code**

While writing a Claude plugin, you want to know whether its skills appear and whether its bundled MCP server connects, using the files in your working copy. Claude Code handles this at launch. Suppose the plugin folder is `expense-reports` and holds a skill named `file-expense`. Once the plugin is loaded, that skill is listed as `/expense-reports:file-expense`, namespaced by plugin name, and the `/mcp` command reports the server's connection state. The session is started by passing the folder's path to `--plugin-dir`:

```bash
claude --plugin-dir ./expense-reports
```